**Getting a 403 on `POST /v1/agents` with the Claude Viewer role. Claude Models on Google Cloud (Anthropic managed). What am I missing?**

You're missing `agents.create`. Google Cloud IAM checks one `claude.googleapis.com` permission per API route and returns HTTP 403 when the caller lacks it. `roles/claude.viewer` carries none of the permissions that change agents. These three belong only to `roles/claude.user` and `roles/claude.admin`:

- `agents.create` for `POST /v1/agents`
- `agents.update` for `POST /v1/agents/{agent_id}`
- `agents.archive` for `POST /v1/agents/{agent_id}/archive`

Ask for one of those two roles on the Google Cloud project. Neither role lets you delete an agent, because deletion isn't offered for agents. Archiving is the available operation.